**Can I get token counts and cost for a single thread?**

*We're curious what one thread in our Managed Agents session consumed: tokens, cost, web searches. Does the Claude API expose that per thread?*

The example response for the beta Get Session Thread endpoint includes a `usage` object with those figures:

```json
"usage": {
  "active_seconds": 0,
  "cache_creation": {
    "ephemeral_1h_input_tokens": 0,
    "ephemeral_5m_input_tokens": 0
  },
  "cache_read_input_tokens": 0,
  "input_tokens": 0,
  "list_cost": { "amount": "2500", "currency": "USD" },
  "output_tokens": 0,
  "server_tool_use": {
    "web_fetch_requests": 0,
    "web_search_requests": 3
  }
}
```

Tokens are split into input, output, cache reads and the two `cache_creation` counts. In `list_cost`, `amount` is a string and not a number, paired with a `currency` such as `USD`. Web fetches and web searches are counted separately under `server_tool_use`.